**We've used Claude Tag in one channel for a while, and our repos and owners have changed since. How do experienced teams stop its memory from going stale?**

Prune it, and put the pruning on a schedule. Claude Tag memory entries written weeks ago can describe a repository, owner, or convention that no longer exists. Ask Claude in the Slack channel to review its memory and drop the entries that no longer apply. Anyone in the channel can make that request.

For ongoing upkeep, set up a routine that repeats the review on a schedule; weekly works well. Between reviews, you can ask `@Claude what do you remember about this channel?` and tell Claude to update or forget any single entry that has become wrong.